**Got the stream open in Python. Now how do I pull the agent's words out of it, and when do I stop looping?** *First week with Claude Managed Agents, be gentle.*

Iterate over the stream and branch on `event.type`. An `agent.message` event holds the agent's response in `event.content`, a list of blocks, so print `block.text` for each block whose `block.type` is `"text"`. Leave the loop on `session.status_idle`, which means the agent has stopped and is waiting for input, or on `session.error`. With the Python SDK for Claude Managed Agents (beta), where `stream` came from `client.beta.sessions.events.stream(session.id)`:

```python
for event in stream:
    match event.type:
        case "agent.message":
            for block in event.content:
                if block.type == "text":
                    print(block.text, end="")
        case "session.status_idle":
            break
        case "session.error":
            break
```